The `DISABLE_TELEMETRY` entry in Claude Code managed settings goes inside the `env` object, with the string `"1"` as its value. Managed settings are the organization-deployed settings that use the same JSON shape as `settings.json`.

```json
{
  "env": {
    "DISABLE_TELEMETRY": "1"
  }
}
```

This JSON turns telemetry off for everyone the policy reaches. If it is delivered only as server-managed settings, sessions that skip them aren't reached, so it should also be deployed through MDM or a managed settings file.